A research associate at a small crypto fund is asked to compare wallet activity across several blockchains before Friday. She works in Claude most of the day and wants to look up tables, run queries and hand her manager a few charts without juggling a separate tool for each chain.

The Allium plugin in the Claude marketplace is aimed at this kind of work. Its listing says it queries blockchain data across 135+ chains, and that users can search schemas (the descriptions of tables and their columns), run SQL, and build queries, charts and dashboards in Allium Explorer. She opens the Allium listing, selects "Add to Claude", and can then move from finding the right table to writing the query to producing the charts with one plugin.